Before inviting an engineer to review vulnerability findings in Claude.ai, an admin should check two things: that the organization's Claude Enterprise account is active, and that the engineer's seat is one that includes Claude Code. An Enterprise plan alone does not cover a user whose seat lacks Claude Code. These are the plan and seat prerequisites for Claude Security, the beta capability that continuously scans repositories and suggests patches.